The `if` field, which filters a Claude Code hook handler by tool name and arguments, works on exactly six events: `PreToolUse`, `PostToolUse`, `PostToolUseFailure`, `PermissionRequest`, `PermissionDenied` and `PreSkillShellCommand`. An event is the point in Claude Code's lifecycle at which a hook fires. Putting `if` on a handler for any other event does not leave the hook unfiltered; instead, the hook doesn't run.